A bot filter in front of a concert hall's web servers drops callers that it doesn't recognize. The site's engineer wants to know what Anthropic's calls to the new Claude approval service look like, so that they get through.

The service is an AI security server for Inference hooks, a feature only Claude Enterprise organizations have, in which Anthropic posts each governed request for an allow or deny verdict. Every such call carries three fixed headers:

```text
Content-Type: application/json
User-Agent: anthropic-dlp/1
Accept-Encoding: identity
```

She can match `anthropic-dlp/1` in the filter. If she wants a marker of her own as well, the administrator can configure custom request headers, which are sent together with the fixed ones. The `webhook-*` signature headers join them once the organization has a signing secret, and the server should verify signatures before enforcing.